`app.sendMessage` shouldn't be retried in code by an MCP App that renders in Claude. The app should leave the button or other control that sends the message usable, so that another attempt is the user's choice. Two pacing behaviors matter here. Claude can refuse messages that arrive quickly one after another, and it can refuse later messages for a short time after the user declines one.